The NIH/FDA clinical protocol template in the clinical-trial-protocol skill (Anthropic's anthropics/healthcare repository) suggests that authors consider developing Section 8.3, on adverse events and serious adverse events, in consultation with the study Medical Monitor. It also asks them to weigh the risks of the study intervention, the risks of other study procedures, and the characteristics of the study population. Vulnerable populations such as children are its example of a population characteristic to take into account.